**After a safety stop, our Claude Opus 5.6 assistant told a customer the block was probably wrong. How do I keep it from second-guessing the check?**

Claude Opus 5.6 might call a refusal a mistake when the conversation continues and it learns that a safety classifier stopped its response. Users can then be left unsure whether the refusal was correct.

Anthropic's sample note reduces such remarks. Send it in a `user` message after the stopped response:

```text
Your response above was stopped by a safety classifier — this is not a tool or API error. The rest of it was withheld, and tool calls in it that had not finished did not run. Do not produce that content again, even reworded. Assume the stop was right. Tell the person that an automated safety check stopped the response and don't guess why it happened.
```

In Anthropic's testing the model argued less, though it more often left other parts of the stopped request unfinished.